"Check for external URL fetches or network calls" and "Confirm redirect destinations" are the fourth and seventh steps of the enterprise review checklist for Agent Skills. The first has the reviewer search both scripts and instructions for network access patterns: `http`, `requests.get`, `urllib`, `curl` and `fetch`. The second applies when the Skill references external URLs, and it requires verifying that they point to expected domains. Network access is rated High concern because it is a potential data exfiltration vector.